A partnerships lead at an infrastructure vendor notices that many prospects already build their products on the same AI model. Deals stall in purchasing, and he wonders what a vendor gains from selling through the model provider's channel.

Anthropic states two benefits of Claude Marketplace for sellers like Snowflake and Vercel. It is a way to reach customers who already build on Claude, and it offers those with an Anthropic commitment a faster way to buy. The speed comes from how the marketplace works: a customer puts part of its existing commitment toward the partner's tool, without a new budget request. The faster path applies to customers that hold a commitment, and as of Anthropic's September 23, 2026 article this use of a commitment was in limited preview. One example in that article was CodeRabbit's Vercel upgrade, which closed within a week.